**Follow-up prompts after Claude drafts an AI policy**

Follow-up prompts continue the same conversation with Claude once a nonprofit's AI policy exists. One can request staff training slides and handouts, including decision trees for when to use AI and when to escalate to human judgment. Another can request a PowerPoint presentation that introduces the policy to the board. A third can request donor messaging, with language for annual reports, website FAQs and responses to direct questions.